**How to test whether the document filter hides a SharePoint or OneDrive file from Claude**

Claude's Microsoft 365 connector reads files through Files.Read, Files.Read.All and Sites.Read.All. It searches SharePoint tenant-wide with the user's own permissions, and site-specific search restriction isn't supported. One filter narrows the results: every file query carries `isDocument=true`, which matches only files that the tenant's search index marks as documents. When the index leaves a file unmarked, Claude misses it and shows no error.

Run this test only when SharePoint's own search finds the file and Claude doesn't.

1. Sign in to Graph Explorer as a user who can open the missing file. If you're asked, consent to Files.Read.All.

2. Pick a word from the file that few other files contain, put it in place of `budget`, and run the search without the filter:

```
POST https://graph.microsoft.com/v1.0/search/query
{"requests":[{"entityTypes":["driveItem"],"query":{"queryString":"(budget)"},"size":100,"sortProperties":[{"name":"LastModifiedTime","isDescending":true}]}]}
```

3. Repeat it with the same word and the filter that Claude applies:

```
POST https://graph.microsoft.com/v1.0/search/query
{"requests":[{"entityTypes":["driveItem"],"query":{"queryString":"(budget) AND isDocument=true"},"size":100,"sortProperties":[{"name":"LastModifiedTime","isDescending":true}]}]}
```

4. Compare the two result sets. A Word, Excel, PowerPoint or PDF file that appears in the first and is missing from the second isn't being marked as a document by your search index. Open a case with Microsoft Support and share both searches. A file that is missing from both sets rules the filter out as the cause.